After adding close-up requests to a pipeline that reads engineering drawings, a team lead notices that token usage per question has jumped. She suspects a bug.

The increase is expected with the Claude Cookbook zoom tool, a developer-implemented tool that crops a region Claude requests from the full-resolution original image and returns it magnified. The tool buys its accuracy with extra tokens, because each zoom call re-sends the conversation plus a magnified crop. A question on which Claude zooms several times repeats that cost on every call.

The trade was measured on Chartography, a benchmark of 100 chart-reading questions. For claude-fable-5, accuracy rose from 29% to 73% on 2026-07-18. Mean cost per question at public API prices rose from 0.08 to 0.95 in a 30-question sample on 2026-07-19, with prompt caching on the zoom runs.